# Troubleshooting Data Charts in the Claude App

These entries cover correlation matrices that Claude builds inline from an uploaded CSV. A correlation matrix is a grid with a cell for each pair of variables.

**The matrix came with no commentary.**
Check whether the prompt asked for any. A prompt without a request for surprises returns the matrix and leaves the reading to you. Include "flag anything that surprises you" and Claude adds its interpretation, pointing to the cells worth attention and those that contradict the expected story.

**The labels don't suit the people who will see the chart.**
Tell Claude who the audience is. A phrase such as "for a committee" shapes how much the labels assume.

**A strong relationship might be driven by something else.**
The chart cannot settle this, because real relationships, confounds and sample quirks look alike in it. A confound is another variable lying behind the apparent link. Open the scatter plot for the pair, then have Claude divide it by a third variable to see whether the pattern persists. For survey data on study habits and GPA, the request could be: "Split the attendance-GPA relationship by study hours. For students in the top quartile of study time, does attendance still predict GPA?"

**You suspect your conclusions go further than the data.**
Ask Claude to make the matrix into a quiz before you present. Claude selects some cells and you say what you would conclude from them. Claude then catches overclaims, such as reading causation into a confound. Deciding which findings stand is still your job.